For a long time, a law-book distributor's internal catalog assistant has run in one workspace under an older arrangement that keeps no data. Its developer wants to adopt the newer safeguards without interrupting staff who use the tool daily.

On Claude Platform on AWS, a workspace on **Legacy ZDR** (Legacy Zero Data Retention) can't be converted to Enterprise Frontier Safeguards (EFS, in beta). The Claude Console marks the **Enterprise Frontier Safeguards** card **Ineligible** for such an existing workspace. An organization with this arrangement creates a new workspace and selects the card during creation.

The move runs side by side. Leave the assistant's traffic on the existing workspace, send test requests with no sensitive data to the new one, and shift real traffic only after you finish checking the setup.